Tomás, a student building his first video call app for Windows, keeps losing track of which object to use at which moment. The Zoom plugin's guide to the Zoom Video SDK for Windows (in anthropics/knowledge-work-plugins) describes the SDK as a tree of singletons and gives each of its five levels a use.

Level 1 comes after SDK init and controls your own streams. Level 2 comes after session join and provides session info. Level 3 gets user objects, Level 4 subscribes to video or share, and Level 5 receives raw frames. The guide's example for each level is:

```cpp
sdk->getVideoHelper()->startVideo();          // Level 1
sdk->getSessionInfo()->getMyself();           // Level 2
session->getRemoteUsers();                    // Level 3
user->GetVideoCanvas()->subscribeWithView();  // Level 4
pipe->subscribe(res, myDelegate);             // Level 5
```

Tomás now checks two things before each call: whether init or join has happened, and which level his goal belongs to.